`has_next_page()`, `get_next_page()` and `next_page_info()` are the three methods that the Anthropic Python SDK provides for manual pagination. They belong to the page object that a `list()` call returns, called `first_page` below. They are the alternative to auto-pagination, in which iterating the result crosses all pages on its own. The example applies two of them to a listing of Claude Message Batches.

```python
client = anthropic.Anthropic()

first_page = client.messages.batches.list(limit=20)
if first_page.has_next_page():
    second_page = first_page.get_next_page()
```